**Q: Can Claude on Android write WhatsApp messages, or only regular texts? I assume it can look people up in my address book too.**

Claude on Android can draft messages for your default messaging app and for third-party apps such as WhatsApp, Slack and Messenger. It can also compose emails, which open directly in your device's email app with the content pre-filled.

The address book assumption is mistaken: Claude does not have direct access to your contacts. What it supplies is the drafted content. You tap the message card in the conversation, the messaging or email app opens, and you review the text and send it as you normally would.